**Reusing preview code on a subagent's stream**

*My accumulator works on the Claude Managed Agents session stream. Do thread streams need a different parser, and can one instance serve every stream?*

The parser carries over, but the instance shouldn't be shared. In the Managed Agents beta, the preview events `event_start` and `event_delta` look the same on a thread stream as on the session-level stream. The accumulate-and-reconcile pattern therefore applies unchanged: append each fragment at `(event_id, index)`, replace the preview when the buffered `agent.message` with the matching `id` arrives, and close leftovers on `span.model_request_end`. Run one accumulator instance per stream connection. Reading the session stream plus two thread streams means three accumulators.